**I'm budgeting a Claude agent that makes dozens of tool calls per task. Does thinking between the calls matter for that?**

It does. Setting output limits or estimating cost for a task with many tool calls is one of three situations where interleaved thinking, Claude's reasoning between tool calls, affects you. Each round of thinking is billed as output and then as input for the rest of the turn. The `max_tokens` parameter applies to each Messages API request, so it doesn't bound the whole loop.

The other two situations are building an agent whose next step depends on what a tool returns, and seeing reasoning appear partway through a loop of tool calls. On the Messages API the feature is on by default as part of adaptive thinking, and in Managed Agents it is always on.